**Q: The Bedrock sample code I found uses Claude Opus 5.5. That means any account can use it, right?**

Not necessarily. Claude Opus 5.5 (`anthropic.claude-opus-5-5`) is served on Amazon Bedrock's `bedrock-mantle` endpoint, but it isn't one of the models marked Open to all Bedrock customers. The same is true of the other two 5.5 models, Claude Sonnet 5.5 (`anthropic.claude-sonnet-5-5`) and Claude Haiku 5.5 (`anthropic.claude-haiku-5-5`), and of Claude Opus 5 (`anthropic.claude-opus-5`). Amazon Bedrock sets access criteria for each Claude model individually. To learn what applies to these four, open the Amazon Bedrock model access page in the AWS console (`https://console.aws.amazon.com/bedrock/home#/modelaccess`). If you need an Opus model that's open to everyone, Claude Opus 4.8 is `anthropic.claude-opus-4-8`.